# Troubleshooting: Claude Code telemetry shows every MCP call as "mcp_tool"

**Symptom.** In your OpenTelemetry backend, Claude Code's `tool_result` and `tool_decision` events for MCP (Model Context Protocol) calls list `tool_name` as `"mcp_tool"`, with no arguments. The `mcp_server_connection` events have no `server_name` and no error message.

**Cause.** `OTEL_LOG_TOOL_DETAILS` isn't set. In that state Claude Code replaces the tool name with the literal `"mcp_tool"` for user-configured servers and leaves out argument content. `tool_result` still has `mcp_server_scope`, and `tool_decision` still has `tool_source`.

**Why a few calls show names anyway.** One exception covers Claude Desktop's in-process servers: in sessions that Claude Desktop owns, both events retain `mcp_server_name` and `mcp_tool_name` inside `tool_parameters`.

**Fix.** With the logs exporter enabled, add the detail variable:

```bash
export OTEL_LOGS_EXPORTER=otlp
export OTEL_LOG_TOOL_DETAILS=1
```

Server names, tool names, and call arguments then arrive in structured events together with the standard identity attributes.

**What to expect afterward.**

- `mcp_server_connection` reports connects, disconnects, and failed connections with `server_name`, `transport_type`, `server_scope`, and error detail.
- `tool_decision` tells you whether the MCP call was allowed or denied and whether config, a hook, or the user decided. It gains a `tool_parameters` payload with `mcp_server_name` and `mcp_tool_name`.

**If you leave the variable off.** Servers supplied by plugins can still be told apart, because `mcp_server_connection` keeps `is_plugin`, `plugin_id_hash`, and `plugin.name`. Names of non-Anthropic plugins are redacted to `"third-party"`.